A high-level view of community feedback that still linked directly to the specific feedback sources was the benefit one company reported after using Claude to condense its data so that nothing was missed. "This makes our work more strategic and enables our teams to create higher impact work," said the manager quoted in Anthropic's case study. He was Justin Dorfman, Open Source Community Manager at the code intelligence company Sourcegraph.